**Worked example: one B2B campaign at Cox Communications, run through CAMI**

This walk-through follows the June 29, 2026 Claude case study on Cox Communications and Accenture.

**The goal.** Of the three priorities that Cox's leadership set for AI (revenue growth, customer experience and cost), growth came first and was hardest to deliver. Sarah Kim, Head of Marketing for Cox Business, said that one-to-many marketing had stopped producing the growth Cox needed. "To meet our revenue ambitions, we had to shift to a more targeted, personalized approach and orchestrate engagement seamlessly from awareness through close," she said, adding that AI became essential to operationalize and scale the new go-to-market model across marketing and sales.

**The tool.** The business-to-business (B2B) marketing team runs its campaigns through CAMI, the Content and Audience Mapping Intelligent assistant. CAMI is the marketing member of a family of marketing and sales agents called "ami," French for friend.

**The steps.** Drawing on a shared knowledge base, CAMI does the following:

1. It generates the campaign brief.
2. It plans the work.
3. It produces content for each micro-industry and segment. Cox markets across 120 micro-industries and eight customer segments, and CAMI factors in how many products a customer has, how they are used, and what competitive intelligence suggests about the customer's area.

**The output.** A single campaign can yield roughly 32 pieces spanning marketing content and sales collateral. Everything flows into Salesforce, and the volume is 50-100 campaigns annually.

**The outcome.** The case study says that personalized content began lifting conversion where broad campaigns had stalled, and that campaigns reached the market sooner. It reported 55% faster speed to market, 40% higher campaign efficiency and an early indication of a 2-point lift in B2B marketing conversion, alongside a 7x return on Cox's first year of AI investment.